**Two questions for a browser service before Claude uses it**

First, which addresses can the browser's network reach? The answer matters because the provider, not you, governs outbound traffic and isolates the host, and egress rules you maintain do not apply. Second, are sessions recorded? If so, all that Claude viewed and entered exists in one more place, and the provider's retention terms decide how it is kept. For agents built on the beta browser toolset in the Claude Python or TypeScript SDK, one control over a hosted browser's requests remains yours: the request hook in the driver.